A transit agency's agent on Claude Haiku 4.5 converts old bus timetables into a new format. Around route 60 of 200 it writes a tidy summary and stops, even though the agent harness, the code running its loop, compacts the conversation whenever space gets tight.

Claude might try to bring work to a close near its context limit unless it knows the harness compacts context or allows saving it to external files, as Claude Code does. Describing that in the prompt is worth considering. Anthropic's sample prompt includes these lines:

```text
Your context window will be automatically compacted as it approaches its limit, allowing
you to continue working indefinitely from where you left off.
```

It also asks Claude to save its current progress and state to memory before the window refreshes, and closes with: "Never artificially stop any task early regardless of the context remaining."